Participants in Project Glasswing are the audience for one of the two models in Anthropic's 5.1 release. While Claude Fable 5.1 took over from Claude Fable 5 for long-running agentic coding, knowledge work, and research, a second model shipped at the same time for those participants. That second model is Claude Mythos 5.1.